# Newsletter recap: four Claude announcements of April 7 and 8, 2026

Two days produced four announcements. The first day's items were research previews with restricted entry, and the second day's were developer tools.

**April 7: the Messages API reached Amazon Bedrock.** The new Claude in Amazon Bedrock endpoint, also known as `bedrock-mantle`, served requests at this path:

```
/anthropic/v1/messages
```

It accepted the same request shape as the first-party Claude API and ran on AWS-managed infrastructure with zero operator access. The research preview was available in `us-east-1`, and interested customers contacted their Anthropic account executive to request access.

**April 7: Claude Mythos Preview was announced.** Part of Project Glasswing, it was offered as a gated research preview for defensive cybersecurity work. Access was invitation-only.

**April 8: Claude Managed Agents opened in beta.** An agent harness is the system that runs a model as an agent, and this one was fully managed. It ran Claude as an autonomous agent with secure sandboxing, built-in tools and server-sent event streaming. Developers created agents, configured containers and ran sessions through the API. Every endpoint required the `managed-agents-2026-04-01` beta header.

**April 8: the `ant` CLI shipped.** This command-line client for the Claude API had three stated benefits: quicker interaction with the API, native integration with Claude Code, and the versioning of API resources in YAML files.

The word "managed" appears in two of these items with different meanings. The Bedrock endpoint put the Messages API on infrastructure managed by AWS, while Claude Managed Agents supplied a managed harness for autonomous agents.